**What to provision for self-hosted Claude Managed Agents**

Self-hosted Claude Managed Agents places the Managed Agents service and its sandboxes on your infrastructure. This inventory names what an infrastructure team supplies and what each item is for.

**1. A place for `cma-server`.** This program is the server. It answers API requests, drives the agent loop, contacts the inference provider each time the agent needs the model, and records agents, sessions and the history of every session.

**2. PostgreSQL, version 16 or later.** The server can run with no database, but its data then exists only in memory and does not survive a restart.

**3. An inference provider.** The provider is where the model runs, and the server sends every model call to the one that you configure. The Claude API is the default. You can instead direct calls to Amazon Bedrock, Claude Models on Google Cloud (Google managed), Microsoft Foundry or your own model gateway. Needing one of these four is itself a reason to choose this hosting option.

**4. Containers or pods for workers.** Workers run the agent's shell and file tools, and a worker does not isolate the agent's `bash` shell. Two ways of running workers handle this: the Docker Compose stack and the `cma-sandboxes` Helm chart each launch a session's worker in its own container or pod. Workers that you start by other means belong in a disposable container or VM that holds nothing you need to protect.

**5. A machine for the admin CLI.** `cma-server-admin` creates environments along with their environment keys. Plan to run it on Linux, on either x86-64 or Arm, or on a Mac with Apple silicon.